Seven is the smallest model count for the Resumable Messages beta among Amazon Bedrock, Amazon Bedrock (bedrock-runtime), Claude Platform on AWS and Microsoft Foundry (hosted on Azure). Those seven models, able to pause a Messages API turn and resume it with a token, are three Opus versions (Claude Opus 5.5, 5 and 4.8), three Sonnet versions (Claude Sonnet 5.6, 5.5 and 5) and Claude Haiku 5.5. The platform with this shortest list is Microsoft Foundry (hosted on Azure).